**John Glasgow on Campfire's goal**

John Glasgow, CEO and Founder of the accounting software provider Campfire, said in Anthropic's case study: "Our ultimate goal is to elevate the accounting profession." Campfire, whose platform is powered by Claude, aims to get there by automating the routine and repetitive aspects of accounting work. Its stated intention is to transform accountants from number-crunchers into strategic advisors focused on driving business growth and making high-impact financial decisions.